# Worked example: building `PermissionUpdate` values in the TypeScript Agent SDK

A developer using the Claude Agent SDK for TypeScript wants three changes: allow one MCP tool for the current session, deny the `Artifact` tool in the project's settings, and add a directory in local project settings. Each change is a separate `PermissionUpdate`, the SDK type for operations that update permissions.

```typescript
const updates: PermissionUpdate[] = [
  {
    type: "addRules",
    rules: [{ toolName: "mcp__tickets__search" }],
    behavior: "allow",
    destination: "session",
  },
  {
    type: "addRules",
    rules: [{ toolName: "Artifact" }],
    behavior: "deny",
    destination: "projectSettings",
  },
  {
    type: "addDirectories",
    directories: ["/work/shared-lib"],
    destination: "localSettings",
  },
];
```

The first entry names the `search` tool of a server called `tickets`, following the `mcp__<server>__<tool>` pattern. Both rule entries omit `ruleContent`, which is legal because a `PermissionRuleValue` requires only `toolName`. They use two of the three `PermissionBehavior` values; the third is `"ask"`.

The directory entry has no `behavior`. That field, along with `rules`, belongs to `addRules`, `replaceRules` and `removeRules`. The two directory operations, `addDirectories` and `removeDirectories`, take a string array named `directories`. The sixth operation, `setMode`, takes a `mode` of type `PermissionMode`.

No entry can drop `destination`, because every variant includes it. Here `"session"` limits the change to the current session, `"projectSettings"` targets per-directory project settings, and `"localSettings"` targets local project settings. `PermissionUpdateDestination` has two more members: `"userSettings"` for global user settings and `"cliArg"` for a CLI argument.